Wen, an on-call developer, has an incident tool connected to Claude Code through an MCP (Model Context Protocol) server. He keeps asking, "Anything new?" and would prefer that Claude sign up for the updates the server offers.

Claude Code pairs two tools for this. `McpEvents` lists the events that connected MCP servers offer and subscribes to one. If Wen's server offers an event for new incidents, Claude can find it in that list and subscribe. `ReadNotifications` is the tool that reads MCP events. It also reads the notifications queued for a cloud session or a Remote Control session. So `McpEvents` handles discovery and subscription, while `ReadNotifications` handles reading. Both are exact tool names that Wen can use in permission rules or hook matchers.